A theater's stage-management tool builds cue sheets in memory, writes each to a temporary file, uploads it for Claude and then deletes it. The detour through disk exists only because the developer assumed uploads need a path.

`client.files.upload(file=...)` in the Anthropic Python SDK accepts several forms. A `PathLike` object such as `pathlib.Path` suits files on disk, a `BinaryIO` file-like object also works, and raw bytes go in a `(filename, content, content_type)` tuple. The tuple removes the temporary file.

```python
from pathlib import Path
from anthropic import Anthropic

client = Anthropic()

# Bytes held in memory
client.files.upload(file=("cues.txt", b"Cue 1: house lights down", "text/plain"))

# A file already on disk
client.files.upload(file=Path("/path/to/file"))
```

Should the tool later adopt the async client, `AsyncAnthropic`, the interface is exactly the same, and the contents of a `PathLike` are read asynchronously without extra code.